**Q: I just heard about cloud scheduled tasks in Claude Code and I like the idea, but I honestly can't picture what I'd use one for. What do people hand off to them?**

Look for work where you would type the same prompt every time a recurring trigger comes around. That pattern is what a Claude Code cloud scheduled task (formerly a routine, and a research preview) is suited to, since it saves the prompt with a repository and connectors and runs it on Anthropic's infrastructure.

Three examples:

- a dependency audit each morning
- a PR triager that starts when a new pull request comes in
- a daily scan of your Sentry tickets to work out which are most urgent

The audit and the Sentry scan recur by time, while the triager recurs on a GitHub event.